**Procedure: a quarterly audit of who scheduled runs act as**

Scheduled deployments on a self-hosted Claude Managed Agents server start agent sessions at set times, and they outlast their creator's employment or role. Until an administrator archives them, they keep opening sessions in that person's name. This audit finds the leftovers.

**1. List who left or lost their role this quarter.** Look up each person's subject in your identity provider. It is the `sub` claim, unless `subject_claim` is set to a different one.

**2. List each person's scheduled deployments.** Percent-encode the subject and send it in the `created_by_ids[]` query parameter. For the subject `idp|4821`:

```
created_by_ids[]=idp%7C4821
```

Include both betas, `managed-agents-2026-04-01` and `self-hosted-2026-12-01`. Without the pair, the server answers with everyone's deployments.

**3. Verify, then archive.** Confirm that every result names this person as creator, and archive each one they created.

**4. Cover the server API key.** Runs created through a person's sign-in act as that person with only the `user` role's default access, even if the person was an administrator. Runs created with the server API key have an administrator's access, and replacing the key doesn't end them. If anyone on your list held the key, repeat the listing with this filter and review the results:

```
created_by_ids[]=server
```

**5. Account for backups.** A restore reverses pauses and archives that came after the backup, which includes the archives from this audit if the backup is older. Pause the restored schedules before any server is started from it.